# How much of my recent Claude Code usage comes from a plugin?

To learn what portion of recent usage a plugin accounts for, a Claude Code user on a Pro, Max, Ultra, Team, or Enterprise plan can view a breakdown that expresses it as a share of the total. The same view attributes shares to skills, subagents, and MCP servers as well. It comes from the `/usage` command, entered at the Claude Code prompt:

```text
/usage
```